A freelance developer building a tutoring site wants video calls with a ready-made interface and needs to know which lines go at the top of the file. The ui-toolkit/web skill in the partner-built Zoom plugin, kept in the GitHub repository anthropics/knowledge-work-plugins, answers this with a minimal working example for the Zoom Video SDK UI Toolkit, a pre-built video UI library for the web. The example opens with two imports, one for the library and one for its stylesheet:

```javascript
import uitoolkit from "@zoom/videosdk-zoom-ui-toolkit";
import "@zoom/videosdk-ui-toolkit/dist/videosdk-zoom-ui-toolkit.css";
```

The two paths begin differently as the skill writes them: the library comes from `@zoom/videosdk-zoom-ui-toolkit`, while the stylesheet path starts with `@zoom/videosdk-ui-toolkit`. The first line binds the library to the name `uitoolkit`, and the rest of the example calls its methods through that name.